**So Semgrep's position is that AI coding should be slowed down for the sake of security, right?**

That misreads it. According to Anthropic's case study, Semgrep aims to ensure that AI accelerates software development while security is maintained, so that the entire software industry gets both speed and safety. Two efforts support that aim. One is an open-source Model Context Protocol (MCP) tool that lets AI assistants like Claude scan their generated code for vulnerabilities before delivery. The other is a set of organizational memory features, in development at the time of the case study, that learn from developer comments and decisions about a codebase.